A seed bank's developer needs wording for an agent on Claude Haiku 4.5 that reconciles germination logs for days at a stretch. The harness compacts context, and the first draft says only "keep going."

Without details about the harness, Claude might sometimes wrap up as the context limit approaches. Anthropic's sample prompt for harnesses that compact context or save it to external files supplies those details:

```text
Your context window will be automatically compacted as it approaches its limit, allowing
you to continue working indefinitely from where you left off. Therefore, do not stop
tasks early due to token budget concerns. As you approach your token budget limit, save
your current progress and state to memory before the context window refreshes. Always be
as persistent and autonomous as possible and complete tasks fully, even if the end of
your budget is approaching. Never artificially stop any task early regardless of the
context remaining.
```

It explains the compaction, asks for progress and state to be saved before each refresh, and rules out artificial early stops. The memory tool is a good companion for the handoffs.